**Finance asked for a worst-case cost per agent run before approving our Claude Managed Agents rollout. Which feature lets me give them a number?**

Session budgets. They are a Claude Managed Agents feature made for bounding how much one session can cost, and each budget is a hard dollar cap on its session. The number you give finance is the cap you choose. The amount is written in cents, so a $10 ceiling is "1000". The details are at platform.claude.com/docs/en/managed-agents/budgets.

Mention one caveat in your answer: Anthropic counts session budgets among the tradeoffs that exchange cost for intelligence, not among the free savings. A workspace spend limit is a separate control that serves as the backstop.